**`/v1/vaults` with no ID after it: what can I send there?**

Two methods, in the Claude Managed Agents API (beta). A vault is a store for credentials that Anthropic manages on your behalf, and this bare path is the collection of them:

```
POST /v1/vaults    CreateVault
GET  /v1/vaults    ListVaults
```

Send `POST` to make a new vault and `GET` to list your vaults. Work on one particular vault, such as reading its details, updating, deleting or archiving it, happens on paths that include `{vault_id}`. In the Python and TypeScript SDKs the same two operations are `client.beta.vaults.create` and `client.beta.vaults.list`. Over raw HTTP, include the header `anthropic-beta: managed-agents-2026-04-01`, which the SDK otherwise adds for you.